A when-to-think instruction limits how often Claude thinks under adaptive thinking, the mode on Claude 4.6 and later models and Claude Mythos Preview where Claude decides how much to reason. It helps when thinking happens more than wanted, which can occur with a large or complex system prompt:

```text
Thinking adds latency and should only be used when it will meaningfully improve
answer quality - typically for problems that require multistep reasoning. When in
doubt, respond directly.
```

On some models effort is the better control: lower it on Claude Fable 5.2 in place of this prompt, and try `low` first on Claude Sonnet 5.6.